One pool of nodes on Google Kubernetes Engine (GKE) handles the recommendation jobs of a vinyl-record shop, and only those jobs should get Claude API access. The developer's stopgap is an `if` statement in the app that checks where it is running.

With Workload Identity Federation, the check can sit in the Anthropic federation rule, the object that matches a workload's token claims to an Anthropic service account. A rule's `condition` matcher takes an expression in Common Expression Language (CEL), and the expression reaches token claims through the `claims.` prefix:

```text
claims.google.compute_engine.project_id == "my-project"
```

A Google identity token requested on GKE with `format=full` includes `google.compute_engine.project_id`, `google.compute_engine.zone`, and `google.compute_engine.instance_name`. Referencing these claims in the `condition` scopes access to a specific cluster or node pool. The pods must ask for `format=full`, because that option is what adds them.